The dashboard for a boat marina's berth-assignment agent shows one session that never finished. Its stop reason reads `requires_action`. Last week the team retired the small service that used to answer slip-depth lookups, but left the tool listed on the agent.

That leftover listing is one cause of this pause in Claude Managed Agents (beta). The lookup is a custom tool, a tool that your own code runs, and a self-hosted sandbox worker answers only the tools registered with it. When a tool is declared on the agent and no worker or client serves it, the session pauses with `requires_action`.

Waiting won't clear it, because the session stays paused until something posts the result, a matching `user.custom_tool_result` for the agent's `agent.custom_tool_use` event. To have the lookup served again, register an implementation with the worker under the declared `name`.